**Q: We pretty-print `tool_use.input` and fix typos in old tool output before replaying history to Claude Fable 5.1. That's cosmetic, so the API shouldn't care, correct?**

Separate the two changes. Claude Fable 5.1 has preserved thinking: each `thinking` block's `signature` records the system prompt, tools and messages before it, and the Claude API requires a match on replay. Only a fixed list of differences is ignored, such as key order and `cache_control` markers. Everything else is an edit.

Reordering keys is harmless, but altering a `tool_use.input` value is not. A typo fixed in tool-result text counts too, as do interior whitespace and image bytes. After such an edit, later reasoning is lost (`drop_block`) or the request fails (`error`). Replay what you sent, unchanged.